`cache_read_input_tokens` and its companion `cache_creation_input_tokens` live under `message.usage` in the Anthropic Ruby SDK. They are the fields for verifying hits on the Claude API prompt cache, the feature enabled by a `cache_control` marker on a request. Both are read from the message that `client.messages.create` returns.

```ruby
usage = message.usage
puts "Cache creation: #{usage.cache_creation_input_tokens}"
puts "Cache read: #{usage.cache_read_input_tokens}"
```